**Migration note: similar cloud names, different Access Transparency coverage**

A team that runs Claude on Amazon Bedrock is moving a service to Claude Platform on AWS. Both run in the AWS ecosystem, but they differ on Access Transparency, the feature for eligible customers that generates an `anthropic_access` event when an Anthropic employee views covered prompts or responses.

**Before the move.** Amazon Bedrock is a partner-operated platform, so Access Transparency does not cover it. The platform's own transparency controls are the place to look.

**After the move.** Claude Platform on AWS is covered. Its events arrive in Anthropic's Compliance API, and they do not appear in AWS CloudTrail. An engineer who searches CloudTrail for `anthropic_access` will find nothing even when events exist.

**The Google Cloud pair splits the same way.** Claude Models on Google Cloud (Anthropic managed) is covered, with events in the Compliance API that are read using Google Cloud credentials. Claude Models on Google Cloud (Google managed) is partner-operated and not covered. The parenthetical in the product name decides the outcome.

**Microsoft Foundry** has no covered counterpart: Access Transparency is not available there.

**Choosing the start date for the record.** Running on a covered platform is only the first condition, because the feature must also be enabled for the organization or workspace. Three timing rules follow:

- Coverage applies from enablement, with a possible delay of up to 2 hours before content is covered.
- Content that was already in the retention window at enablement might produce events when accessed, without any guarantee.
- The enablement date is the date to write down as the beginning of reliable coverage.